**`tags` in Create Workspace**

`tags` is an optional body parameter of the Claude API's beta Create Workspace endpoint (`POST /v1/organizations/workspaces`). It holds user-defined tags as a map of string keys to string values. One naming rule applies: a tag key may not begin with `anthropic`, so a key like `team` is allowed and a key like `anthropic_team` is not.

```json
{
  "name": "Search",
  "tags": {"team": "search", "env": "staging"}
}
```